A security team that wants to know how to run a security review for the unified Claude experience, or an admin who wants the rollout timeline and the preparation steps available now, will find both topics in one Anthropic webinar. The same session explains how governance becomes simpler for admins under unified Claude and why end users find Claude easier to use for work. Its title is "Unified Claude: Security and admins Q&A session".